`max_tokens` serves as a backstop when long visible responses drive Claude API cost, not as the main control. The primary step is to specify the output shape, with an example showing what the reply should look like. A stop-sequence sentinel, meaning a marker that ends generation when the model writes it, adds a way to exit early.